**My developers get bounced to the browser login every hour through our Claude apps gateway. I thought the CLI always refreshed in the background?**

It refreshes silently only when your identity provider (IdP) issues refresh tokens. If the IdP can't issue them because `offline_access` is unavailable, there is no silent refresh. The gateway's bearer token lifetime, `session.ttl_hours`, defaults to `1`, which matches the hourly login your team sees.

In that situation, raise `ttl_hours` to `8` or `12` in `gateway.yaml`:

```yaml
session:
  jwt_secret: ${JWT_SECRET}
  ttl_hours: 8
```

The gateway reads the file once at startup, so restart it to apply the change. A shorter lifetime deprovisions faster, so the longer value gives up some of that speed.